A crossword publisher has one clue-editing agent that knows the house style. When a year's worth of puzzles is revised in bulk, the editor wants every clue handled by that agent, with no helpers made up on the spot.

In Claude Managed Agents (beta), bulk jobs like this run as dynamic workflows: the lead agent writes a program that runs many agents in phases. By default, that program may define agents of its own. Disabling `inline_agents` under `workflows`, in the `multiagent_20261001` block, removes that ability and leaves only the listed agents:

```python
"workflows": {
    "type": "enabled",
    "predefined_agents": [...],
    "inline_agents": {"type": "disabled"},
}
```

The clue editor goes into `predefined_agents`, which takes up to 20 agents already created. At least one is required here, since an empty list makes the request a 400. Placing the editor only in `subagents.predefined_agents` won't work, because workflows don't use that roster.